**Q: Those long `encrypted_content` strings in Claude's web search results look like noise, so I strip them before saving chat history. Follow-up messages now fail with a 400. Related?**

Yes, the stripping causes it. The Messages API decrypts `encrypted_content` on later requests to put the earlier search results back into Claude's context. A request in which that value is absent or altered fails validation with a 400 error. Store the assistant's content blocks whole and return them exactly as they arrived. In the Python SDK:

```python
import anthropic

client = anthropic.Anthropic()
tools = [{"type": "web_search_20250305", "name": "web_search", "max_uses": 5}]
messages = [{"role": "user", "content": "When was Claude Shannon born?"}]

first = client.messages.create(
    model="claude-opus-5-6", max_tokens=4096, messages=messages, tools=tools
)
messages.append({"role": "assistant", "content": first.content})
messages.append({"role": "user", "content": "And where?"})
second = client.messages.create(
    model="claude-opus-5-6", max_tokens=4096, messages=messages, tools=tools
)
```